The owner of a yoga studio keeps her business records in Notion and wants each payroll review to land there. The payroll-prep skill in Anthropic's small-business plugin honors a docx, md, notion or canva output preference by delivering the same run sheet content in that form. For Notion, Claude creates a page via the connector in a named destination and never overwrites. A docx or md preference produces a DOCX or markdown file. With canva, Claude creates a Canva Doc via the Canva connector, as a new design each run, named with the date, and tables become lists. If the studio's Notion account is not connected, Claude falls back to the visual artifact, an HTML run sheet, and says that the missing connection is the reason. The same fallback applies when Canva is not connected.